**Won't changing `tool_choice` invalidate the thinking blocks I'm replaying?**

*I've learned that touching tools breaks preserved thinking, so I've been avoiding every tool-related parameter in my test replays.*

You can change this one. On Claude API models with preserved thinking, such as Claude Fable 5.1, the check compares a prefix made of the `system` prompt, the set of `tools` and the messages before each thinking block. `tool_choice` sits outside that prefix.

Setting `tool_choice` to `none` therefore causes no break, and it stops any tool from being called during the replay, whether server-side or your harness's own. The replay script `drop_block_probe.py` applies that setting to every request that declares tools. Leave the `tools` list itself exactly as captured.